**How do I stop developers from loading their own skills, hooks and MCP servers in Claude Code?**

*I run IT for an engineering team. Is there one switch that blocks the customizations people put in their home folders and repositories?*

Yes, `strictPluginOnlyCustomization`. This Claude Code setting blocks skills, agents, hooks and MCP servers that come from user and project sources. It belongs only in managed settings, the configuration your organization deploys, so it isn't a key for a developer's `~/.claude/settings.json` or a repository's `.claude/settings.json`. By default it is unset, which means nothing is locked until you add it. To lock all four kinds of customization, put this in `managed-settings.json`:

```json
{
  "strictPluginOnlyCustomization": true
}
```